`.claude/skills/launch-your-agent/` holds the main skill of Anthropic's anthropics/launch-your-agent repository, a Claude Code skill for building on Claude Managed Agents. The skill has 4 phases in this order: interview → stage & launch → grade & iterate → run without you. The directory also includes references, which cover interview mapping, verified API call shapes, an examples bank and an overview template.